The Hardware Buddy BLE Protocol, which the Claude desktop apps use over Bluetooth LE, puts only UTF-8 JSON on the wire: one object per line, each terminated with `\n`. Notifications fragment at the MTU boundary, so one line can span several packets. The desktop reassembles such lines on its end, which means a device can simply send the bytes. For incoming data the device has to do the same work itself, accumulating bytes until it sees `\n` and only then parsing.